`s3:GetObject`, `s3:ListBucket` and `kms:Decrypt` are the three permissions needed to read a prefix of an Amazon S3 Case bucket in Enterprise Frontier Safeguards (beta). They apply to the prefix, the bucket and the bucket's key respectively. Limit `s3:ListBucket` to the prefix with an `s3:prefix` condition, since the rest of `transcripts/` can hold requests that never lead to a Safety Case (Anthropic's request to investigate messages). A reviewer who writes responses also needs `s3:PutObject` on `review-responses/*` and `kms:GenerateDataKey` on the key.